Staffing is the open question for a semiconductor firm's internal test-report analyzer. The team will store data in its own Amazon S3 bucket and assumes Anthropic will keep looking at anything flagged. It also hopes to share that bucket with a sister division's Anthropic organization.

Neither assumption fits Enterprise Frontier Safeguards (EFS), in beta on Claude Platform on AWS. Customer-owned storage needs Anthropic Human Review to be off, so people inside the firm have to review Safety Cases themselves. The rollout plan should name those reviewers alongside the cloud admin and the Organization Admin. As for sharing, the bucket should be planned for use with one Anthropic organization only, which means the sister division plans its own bucket if it adopts EFS as well.